**New to async here. In the cookbook's fixed API client, where do the failed requests go? Are they just thrown away?**

No, they come back alongside the successful ones. In the Claude Cookbook "Memory & context management with Claude Sonnet 4.6" (published May 22, 2025), the corrected Python client returns every outcome as a `FetchResult`, a dataclass with the fields `endpoint`, `status`, `data` and `error`. When a request raises an exception, the message is stored in `error`. The `is_success` property is true when `error` is `None`, so callers split the list themselves:

```python
successes = [r for r in results if r.is_success]
errors = [r for r in results if not r.is_success]
```

The original client only counted failures and lost their details. The fixed one captures every result in the same structure.